A healthcare analyst's front-page takeaways are one-line fragments, and the years in his small table do not show which figures are reported and which are forecast. Task 5 of the initiating-coverage skill, from the equity-research plugin in Anthropic's anthropics/financial-services repository, sets a format for both. Page 1 carries 3-4 investment bullets. Each uses the ■ character, has a bold topic header plus 3-5 sentences, and leads with key numbers. The skill's example bullet opens this way:

```
■ **Vertical SaaS leadership and regulatory moat should enable $50bn+ TAM by 2030.**
```

The financial summary table on the same page covers 2-3 historical years and 2-3 projected years. Years are marked "A" for actual and "E" for estimate, as in 2024A and 2029E. He expands each fragment into a full bullet and adds the letters to his column headings.